How many people were active this week, how well seats are utilized, which ten users spend the most, which connectors lead, and how spend divides among models are all questions a Claude Enterprise admin can answer quickly in one place. Totals for the month, quarter and year to date appear there too, along with separate views for Claude Design, Cowork, Claude Code and chat. That place is the Analytics page, listed in the user menu and located at claude.ai/analytics.